# Design note: labeling how a credential's creator was authorized

**Goal.** Reduce the `authorization_basis` object of a `ccr_agent_proxy_credential_created` activity, returned by the Compliance API at `GET /v1/compliance/activities`, to a short label. The activity records creation of a Claude Code agent proxy credential, and the object explains what authorized the actor.

**Two separate questions.** `via_full_manage` answers the question of scope: true for an actor holding the organization-wide Claude Tag management permission, false for an actor authorized for the Slack channel. `via_entitlement_leg` answers the question of origin: true for a custom role assigned in Roles & permissions, false for a built-in Owner or Admin role.

**Test direct assignment first.** An owner or admin can make someone a manager of a Slack channel directly (see `ccr_channel_manager_added`). The event then has `via_account_assignment` set to true, and both other booleans are false. Checking `via_entitlement_leg` first would wrongly label that actor as a built-in Owner or Admin. Events that predate direct assignments lack the field, so a missing value is handled as false.

```python
def label(basis):
    if basis.get("via_account_assignment"):
        return "direct channel-manager assignment"
    scope = ("organization-wide" if basis["via_full_manage"]
             else "claude_tag_channel:manage")
    origin = ("custom role" if basis["via_entitlement_leg"]
              else "built-in Owner or Admin role")
    return f"{scope} via {origin}"
```

**Rejected option: deciding from `granting_role_ids`.** That array lists the custom roles, with IDs like `rbac_role_01HX...`, that granted the per-channel `claude_tag_channel:manage` permission. An empty array is ambiguous. It occurs when `via_full_manage` is true, because no per-channel role grant was evaluated, and also when `via_account_assignment` is true, because no role stands behind a direct assignment.